Coefficient SuperAgent, a business data agent in the Claude marketplace, is started by signing in with a work account. Its listing sets one more requirement: the user's workspace needs at least one connected data source. SuperAgent itself can give the user the link for connecting a data source.